**Q: Our network logs show Claude Desktop calling `api.anthropic.com` a few minutes into a Code session, even though we're a third-party deployment. What's that request, and can we turn it off?**

It's likely the plugin list. Claude Desktop v7.37095.0 (2026-11-24) changed local Code sessions in third-party (3P) deployments to request Anthropic's plugin list from `api.anthropic.com` within ten minutes of starting.

Any one of these settings stops the request:

- `disableAutoUpdates` set to `true`
- `disableNonessentialTelemetry` set to `true`
- `userPluginMarketplacesEnabled` set to `false`

The third key goes to `false`, unlike the first two. Each option also stops automatic plugin updates in those sessions, so expect both behaviors to end together.